**When a Windows PC can't run the Claude Science virtual machine**

Some Windows PCs can't start the virtual machine that normally keeps Claude Science code apart from other software and from files you haven't added. With Claude desktop app 19.39161 or newer, such a PC still has a route: the chat proposes running code directly on Windows. Accepting means files are less protected than the virtual machine would keep them, and Team and Enterprise users need an Owner to have allowed it. To accept the proposal, select **Turn on** in the chat.